Whether to retry a Claude API request and how long to wait first are two decisions that the Anthropic C# SDK can take from response headers. The status code normally settles the first, but it is overridden if the response includes `x-should-retry` set to `true` or `false`. The pause between attempts is either a short exponential backoff or the duration given in the `retry-after` header.